When every URL in a delegated fetching task falls under the preapproved domains or your `WebFetch(domain:...)` allow rules, Claude Code's auto mode can leave out the spawn-time and per-action classifier checks. In exchange, the subagent runs in `dontAsk` mode, which denies a further fetch that needs approval rather than prompting. The classifier still reviews the finished work and report before the parent reads it. This shortcut applies to the `web-fetch` subagent.